Changing a Claude Code session's working directory partway through, while leaving the prompt cache unbroken, became possible with version 2.1.169. A user who starts in one directory and later needs the session to work in a different one can relocate it in place. The slash command that performs this move is `/cd`.